While drafting a methods paragraph, a liver researcher needs to state in order what her one-call deconvolution helper did. The helper is `deconvolve_spatial`, from the spatial reference of the scvi-tools skill in Anthropic's Bio-Research plugin (anthropics/knowledge-work-plugins). It first subsets the single-cell reference and the spatial data to their common genes, since DestVI requires gene overlap, and creates a "counts" layer from `X` where one is missing. Next it trains `scvi.model.CondSCVI`, the reference model that DestVI requires. It then builds the spatial model from that one, trains it, and calls `get_proportions()` for per-spot cell type proportions.

```python
ref_model = scvi.model.CondSCVI(adata_ref, n_latent=n_latent)
ref_model.train(max_epochs=max_epochs_ref)

scvi.model.DestVI.setup_anndata(adata_spatial, layer="counts")
spatial_model = scvi.model.DestVI.from_rna_model(
    adata_spatial,
    ref_model
)
spatial_model.train(max_epochs=max_epochs_spatial)
proportions = spatial_model.get_proportions()
```